**What a resumed reply inherits and what it drops**

Credentials sent with a call that stopped are still used when an Anthropic TypeScript SDK message thread (beta) resumes the reply under the `resumption-2026-10-08` beta with `resumption` enabled. They are inherited along with the rest of that call's params and `headers`. Left behind are `fallback_credit_token` and request options like `signal`. Supplying `headers` on the resume swaps out the entire earlier set. Changes are possible, but most param changes cause the API to reject the resume. The three ways to make one are passing new values, `update()` on the thread, and `setMessagesParams()` on a tool runner.